**Symlink write refusals in Claude Code**

Three messages cover writes involving symbolic links:

* `it is a symbolic link. Write to the link's target path instead`: a link sits at the requested write location, such as a `CLAUDE.md` symlinked to `AGENTS.md`.
* `Refusing to write through symlink: <path>. Resolve the symlink and pass the real target path explicitly.`: the same condition caught when another writer opens the file, as with a symlinked `.mcp.json`.
* `Refusing to write into symlinked directory: <path>`: the folder holding the file is itself a link, for example a project's `.claude/` directory linked elsewhere.

In each case the write doesn't run.